**Q: A colleague told me the Lead Follow-Up for GoHighLevel plugin ships with six skills. Is that the right count, and what are they called?**

Six is right. Each skill in MakeBox's Lead Follow-Up for GoHighLevel plugin has its own name and a description of when to use it. The Claude marketplace listing gives these:

- `check-follow-up-results` reports on delivery and replies.
- `find-waiting-leads` finds leads waiting for an answer.
- `more-gohighlevel-tools` reads or changes other parts of GoHighLevel.
- `revive-quiet-leads` writes to leads who stopped answering.
- `set-follow-up-reminders` adds reminder tasks on contacts.
- `write-follow-ups` writes SMS or email replies for approval and sends them.